Customers of a paint calculator ask how many cans a room needs, then change the number of coats. The Python developer wants Claude Opus 5.6 to build on the calculation it already reasoned through.

On the Claude Messages API, the answer is one `messages` list that is reused for both calls. The first response's whole `content` is appended as the assistant turn. It includes the thinking blocks, where Claude's reasoning comes back, and passing them along unchanged lets Claude keep that earlier reasoning.

```python
client = anthropic.Anthropic()

messages = [{"role": "user", "content": "Walls total 60 square meters and a can covers 25. How many cans for two coats?"}]

first = client.messages.create(
    model="claude-opus-5-6",
    max_tokens=16000,
    thinking={"type": "adaptive"},
    messages=messages,
)

messages.append({"role": "assistant", "content": first.content})
messages.append({"role": "user", "content": "What about three coats?"})

second = client.messages.create(
    model="claude-opus-5-6",
    max_tokens=16000,
    thinking={"type": "adaptive"},
    messages=messages,
)

for block in second.content:
    if block.type == "text":
        print(block.text)
```

The closing loop checks each block's type and prints only the answer text.